Each top-level field of `usage` is a running sum over executor iterations when a Messages API response involves the Claude API's beta advisor tool, where an executor model consults an advisor model mid-generation. This holds for `input_tokens`, `output_tokens`, `cache_read_input_tokens` and the rest. Two executor iterations with 412 and 1,348 input tokens produce a top-level 1,760, and their 89 and 442 output tokens produce 531. The advisor's 823 input and 1,612 output tokens are listed only in `usage.iterations`. Summed `input_tokens` exceeds any single prompt, since later iterations re-send the growing conversation.